Kwame's localization agent browses a folder of several hundred templates on a Model Context Protocol (MCP) server, yet only some of them show up. His client reads one response and stops.

He is probably ignoring pagination. SEP-2640, the MCP Skills Extension (Final, created 2026-04-23), pages `resources/directory/read`, its optional method for listing a directory's direct children, the same way as `resources/list`. When a result includes `nextCursor`, the client passes that value back as the optional `cursor` parameter to retrieve the next page:

```json
{
  "jsonrpc": "2.0",
  "id": 8,
  "method": "resources/directory/read",
  "params": {
    "uri": "skill://pdf-processing/templates",
    "cursor": "<nextCursor from the previous result>"
  }
}
```

Kwame's first request leaves `cursor` out, and his loop repeats for as long as results include `nextCursor`. The server must have declared `directoryRead: true` for any of these calls.